**A 400 error on the way back from a model without system messages**

Your router trimmed the `role: "system"` messages and rewrote the top-level prompt for a turn on Claude Opus 4.7, then reused that altered request on a model that accepts system messages. If that model has preserved thinking, a 400 error can follow, because earlier thinking blocks are tied to what preceded them and the prefix check sees a change. Rebuild the return request from the complete stored history, and restore the system prompt and tools as they were at first.